As a general rule, work done through Claude Managed Agents does not qualify for zero data retention (ZDR). The product, which is in beta on the Claude API and Claude Platform on AWS, treats sessions as stateful resources and keeps transcripts until you delete them. Exactly one exception to the ineligibility is named, and self-hosting alone does not meet it. That exception is self-hosted Managed Agents under Legacy ZDR.